A developer of an invoice-reconciliation tool uses a regular expression to pull a vendor name out of the first message each worker gets. The display also shows a blank where the sender's name should be.

These workers are threads of a workflow run in Claude Managed Agents (beta). In a run, the server executes a workflow, which is a program that the primary thread's agent writes. The first `agent.thread_message_received` on each run thread is the prompt that the workflow wrote. Its `from_session_thread_id` holds the primary thread's ID, and the API leaves `from_agent_name` unset, which explains the blank.

The regular expression should go. The API makes no guarantee about the prompt's text, so code shouldn't parse it. For the sender label, the tool can compare `from_session_thread_id` with the primary thread's ID and supply a caption of its own, such as "workflow prompt".